For an internal trend report, a sports-nutrition brand wants to chart two things from Cowork sessions: what Claude searched the web for, and which sites it cited. Only the first is possible from a Compliance API local session transcript, which Claude Enterprise organizations can retrieve.

With web search, the query survives in the tool call's `input`, and the answer's text is returned. The search results are replaced by a `[N non-text item(s) not shown]` entry, and citation metadata on the answer is omitted. Both the tool result block and the cited `text` block are flagged `truncated: true` for that reason.

The code execution tool follows the same pattern: the code appears in `input`, while its non-text output is swapped for the placeholder. Build the chart from queries, parsing `input` as a JSON-encoded string, and drop the citation column.